**Avoiding a repeat tool fetch from an MCP server**

Multi-turn conversations on the Claude API's beta Messages API are stateless, so the caller supplies prior turns in `messages`. To keep a follow-up request from querying an MCP (Model Context Protocol) server for its tool list a second time, pass the earlier assistant message exactly as it was received. The piece that must remain in it is the block holding the previously fetched listing, which has `type: "mcp_tool_listing"` (`BetaMCPToolListingBlock`).